**I'm an Owner on our Enterprise plan, and researchers are telling me Claude Science can't reach scientific databases. What do I check on my side?**

Open **Organization settings > Capabilities** (claude.ai/admin-settings/capabilities) and confirm that two toggles are on: **Allow network egress** and **Allow plugin-listed web requests**. On Team and Enterprise plans, this check falls to an Owner.

If the failing site was added by an update to a Claude Science plugin, you may need to allow that site on the same settings page.

There is a limit to be aware of. Searching scientific databases and other websites with Claude Science, which is in beta, may not be available for your organization.